An administrator at a Claude Enterprise organization might want an inventory of users' scheduled tasks, the details of a single task, or a way to delete one programmatically. None of those three operations exists in the Compliance API. What it does offer is the remote session list, where cloud runs of Cowork scheduled tasks appear as sessions.